During initialisation, the `/ip-legal:portfolio` skill in Anthropic's claude-for-legal repository limits what goes into `next_deadlines`, the per-asset list of computed deadlines in `portfolio.yaml`. It tells Claude to fill the list with only the two or three closest upcoming items. Deadlines further out, such as 10-year renewals decades away, are computed on demand during reports rather than stored speculatively.